**Troubleshooting `user.interrupt` in Claude Managed Agents sessions**

These entries apply to Managed Agents (beta, `managed-agents-2026-04-01`). In a multiagent session, the coordinator agent uses the primary thread and each subagent has a child thread identified by a `session_thread_id`.

**All subagents stopped, although only the coordinator was meant to stop.** The event was probably sent without `session_thread_id`. In that form it reaches each non-archived thread in the session, primary and children alike.

**The interrupt had no visible effect.** Look at the thread's status. A thread that is idle with `end_turn` or `budget_reached` treats the interrupt as a no-op.

**The request returned a 400.** Check whether the `session_thread_id` refers to a terminated thread. Naming one is an error rather than a no-op.

**A subagent went idle with error tool results and no reply from the model.** This is expected when the child thread was blocked on `requires_action`, meaning it had tool calls pending. The interrupt ends each one with `"Tool execution was interrupted before completion. Please retry."` and re-emits `session.thread_status_idle` carrying `stop_reason: end_turn`, with no model sampling in between. Threads of a dynamic workflow run are governed by separate rules.

**A self-hosted session sits `idle` and nothing progresses.** On a self-hosted environment, a worker claims a work item and can fail it, for example with a memory-store mount error. The session then stays `idle`. In this case `user.interrupt` does something useful to an idle session: it re-queues the failed work, and the next worker claim tries it again.